"Summarization with Claude", published in the Claude Cookbook in August 2024, ends its list of six best practices with advice to consider the ethical implications and limitations of AI-generated summaries. The guide places this item beside its technical recommendations on prompts, examples, guided summarization, long documents and evaluation. It states the point in general terms, as something to keep in mind when building a system that summarizes documents with Claude.